The `max_tokens` cap on a Claude API response is invisible to the model, so a lower value does not lead it to economize. Turns that needed more room are discarded, yet they are billed. Retries rarely repair the damage: most capped attempts fail again at the same cap, and a retry at a higher cap adds the price of the wasted attempt. Savings should come from effort, the setting for how much thinking, tool calling, and self-verification the model does, which the model can see.